Dispatchers at an electric-bus depot plan charging schedules with an assistant hosted on Claude Platform on AWS. A thread lasts all day, and the developer wants the morning's messages condensed while Claude's reasoning about the afternoon remains usable. He needs to know which models he can offer.

Claude Platform on AWS provides compaction and preserved thinking in beta through the Messages API. Compaction means that the API writes a summary of older messages; on models with preserved thinking, thinking blocks in turns kept after that summary can stay valid. Seven models are listed:

- Claude Fable 5.2 and Claude Fable 5.1
- Claude Opus 5.6 and Claude Opus 5.5
- Claude Sonnet 5.6 and Claude Sonnet 5.5
- Claude Haiku 5.5

No Claude Mythos model is on this list. He adds the `compact-2026-09-04` beta header and can send each compaction request to the model that the conversation uses.